**I'm new to our legal ops team and was told I'll be reading NDA triage reports from Anthropic's Legal plugin. Once I'm past the header, what should I expect to see?**

The NDA Triage Report template in the plugin's triage-nda skill has four parts after the header. Screening Results is a table that marks each criterion PASS, FLAG or FAIL and adds notes; the criteria include Mutual Obligations, Definition Scope, Term and Standard Carveouts. Issues Found comes next, with one block per issue:

```
### [Issue 1 -- YELLOW/RED]
**What**: [description]
**Risk**: [what could go wrong]
**Suggested Fix**: [specific language or approach]
```

The Recommendation then names a specific next step: approve, send for review with specific notes, or reject/counter. The report closes with a numbered Next Steps list.